To plan next year's budget, a museum's audio-guide team wants Claude usage from July through September, and would like a two-year history if possible. Their old script sent any start and end date and paged forward.

The legacy Usage and Cost API allowed that; the beta Usage and Cost Analytics API sets bounds. `starting_at` can't precede January 1, 2026, and must fall within the last 456 days, which rules out the two-year history. One request spans 31 days at most, or 24 hours with `1m` buckets. `ending_at` is mandatory once `time_bucket_width` is set.

In the Python SDK, the team issues one request per month:

```python
client = anthropic.Anthropic()

edges = ["2026-07-01", "2026-08-01", "2026-09-01", "2026-10-01"]
for start, end in zip(edges, edges[1:]):
    rows = client.beta.organization.analytics.usage.list(
        starting_at=f"{start}T00:00:00Z",
        ending_at=f"{end}T00:00:00Z",
        group_by=["model"],
    )
    for row in rows:
        print(f"{start} {row.group.model}: {row.usage.total_tokens}")
```